Several contractors have configured the Mac at a climbing gym over the years, and nobody knows what they changed. A developer now wants it to run a route-setting agent with saved notes, using memory stores in self-hosted Claude Managed Agents (beta on the Claude API). That needs an `mnt` line in `/etc/synthetic.conf`, the file from which macOS creates the `/mnt` link.

He looks before appending:

```bash
cat -et /etc/synthetic.conf
```

Tabs appear as `^I` and line ends as `$`. The output decides the next move:

* `mnt^ISystem/Volumes/Data/mnt$` is present: the line is already in place, so he moves on.
* A different line starts with `mnt`: he stops, because something else on this Mac defines `/mnt`.
* The last line lacks `$`: he ends it first, then adds his line.

```bash
echo | sudo tee -a /etc/synthetic.conf
```

* Anything else, including empty output or `No such file or directory`: he adds the line.